Claude in Slack, Anthropic's integration that adds Claude to a Slack workspace (announced October 1, 2025), limits its reach to what the user can already see. It searches only the public and private Slack channels that the user has access to. More broadly, it accesses only channels and conversations the user has permission to view, and it respects all existing Slack permissions.